Not every incompatible change to the C# client for the Claude API produces a new major number. When almost all users are expected to see no effect in practice, the change may arrive in a minor release. "The vast majority" is not everyone, so a project with unusual usage could still be affected by that minor upgrade. This low-impact allowance is one of two departures from Semantic Versioning (SemVer) in the Anthropic C# SDK, published on NuGet as `Anthropic`.